**Q: I already have RAG search over my documents. What would building a knowledge graph with Claude get me?**

The payoff is multi-hop reasoning, according to the Claude Cookbook guide "Knowledge graph construction with Claude". A multi-hop question needs a chain of facts that never appear together in any single document. The guide's example is "Which locations are connected to people who flew on Apollo 11?" Answering it takes one step from the mission to its people and another from those people to places, and those links can sit in different documents.

RAG retrieval won't chain the facts for you. A knowledge graph stores entities as nodes and typed relations as edges, so following the chain becomes graph traversal. Questions such as "which vendors are connected to this incident" call for the same approach.